The fixtures in `managed_agents/example_data/`, the sample inputs for the Claude Managed Agents notebooks in Anthropic's claude-cookbooks repository, are small by design. Each is sized so that a human can read it in a couple of minutes. A reader can open the files directly and follow what the agent is reasoning about. The fixtures are still kept large enough that the agent has something genuine to figure out.